`delivery.secret` is the webhook signing secret in SEP-3415, the Model Context Protocol (MCP) Events extension created 2026-10-05. Secrets are per subscription, which limits the blast radius if one leaks. Rotation is driven by the client, with a dual-sign grace window. TLS is required to protect both the secret and event payloads from eavesdropping in transit: callback URLs are `https` only, and a subscribe request with a non-`https` URL is rejected.